A library consortium's reference chatbot has a poller, written over plain HTTP, that reads Anthropic's cases. Its author is writing the loop's exit test and has three candidates: an empty page, a page smaller than requested, or a missing continuation value.

Only the third works with the Safety Cases API, which is in beta and part of the Compliance API. Each list response has a `next_page` field. The poller sends that value as `page` on the following request and stops when `next_page` is `null`. A page can be short or empty while `next_page` is still set. The rule covers both Safety Cases and Safety Notices, Anthropic's messages about those cases or the organization.

The value belongs to one list result. The API refuses it with a 400 error if the filters or the order differ, so it shouldn't be kept between runs.